**Blocks that arrive complete in `content_block_start`**

`content_block_start` delivers some Claude API content blocks complete: `redacted_thinking`, server-tool results and MCP tool results. Other blocks arrive as a placeholder plus one delta, as compaction does. Not every block has deltas, and new block types keep appearing, so the Claude SDKs' shared rule, recorded in the anthropic-sdk-rust CLAUDE.md, is to default to passing a whole block through.